**Q: Can I narrow a `/competitive-brief` run to certain topics? And what happens if I don't?**

You can. The competitive-brief skill in the Marketing plugin of Anthropic's knowledge-work-plugins repository accepts optional focus areas, chosen from six:

- Messaging and positioning
- Product and feature comparison
- Content and thought leadership strategy
- Recent announcements and news
- Pricing and packaging (if publicly available)
- Market presence and audience

When you name none of them, the skill tells Claude to cover all six. Pricing and packaging carries a condition that the others don't: it is covered only if the competitor's pricing information is publicly available.